Some questions are answered faster drawn than said. When that is the case in a chat on claude.ai on the web or in the Claude desktop apps, Claude can produce a clickable diagram, a filterable chart or a piece that plays sound, shaped to what was asked. It arrives together with the streaming text, and the person can keep asking questions once it appears. This capability is Claude's inline visuals, a beta feature that every plan includes for now and that mobile does not yet have.